Two cofounders of a meal-planning startup disagree about their cloud setup. One has sketched an elaborate design, while the other points out that they have no customers yet, a limited credit balance and nobody to maintain it. The AWS Startup Advisor plugin, found in the Claude marketplace on claude.com, is aimed at this kind of decision. According to its listing, it "recommends the smallest architecture that fits your stage, credits, and team." Those three factors are the ones the second cofounder raised: how far along the company is, what credits it holds and who works there. The listing adds that the plugin can then scaffold the recommended architecture, meaning set up its starting structure. The cofounders would get the recommendation first, in their coding assistant, and could have the scaffolding follow from it.